**Bumped Anthropic's Go SDK from an early v2 to the latest, and now `OfBetaManagedAgentsMultiagentSelfs` is an `unknown field`. Was the feature pulled?**

Only the spelling changed. The latest version removes a stray `s` from six beta union field names, and older v2 versions keep it. On `undefined` or `unknown field`, try the other form. Five are Managed Agents names:

| Older v2 | Latest |
| --- | --- |
| `OfBetaManagedAgentsAgents` | `OfBetaManagedAgentsAgent` |
| `OfBetaManagedAgentsAdvisors` | `OfBetaManagedAgentsAdvisor` |
| `OfBetaManagedAgentsMultiagentSelfs` | `OfBetaManagedAgentsMultiagentSelf` |
| `OfBetaManagedAgentsAgentWithOverridess` | `OfBetaManagedAgentsAgentWithOverrides` |
| `OfBetaManagedAgentsModelConfigsEffortBetaManagedAgentsEffortLevel` | `OfBetaManagedAgentsModelConfigEffortBetaManagedAgentsEffortLevel` |

Constructors named after the first two lose the `s` as well, and the other three have no constructor in v2. The sixth rename is `OfContainers` to `OfContainer` in the beta unions.